**Q: I inherited admin duties on an older Claude Enterprise plan. What separates a Chat seat from a Chat + Claude Code seat, and does everyone need the same one?**

These are legacy seat types, found on some existing usage-based Enterprise plans and in HIPAA-ready Enterprise organizations. A Chat seat covers Claude on web, desktop, and mobile apps. A Chat + Claude Code seat has everything in Chat and adds access to Claude Code.

Members don't have to match, because the two types can be mixed within one organization. Give Chat + Claude Code seats to the people who need coding workflows and leave the rest of the team on Chat.